Everything in a subtitle-translation project is a command-line subcommand: one extracts captions, one translates them with Claude, one writes the files back. The maintainer wants quality scores for the translations and dreads bolting on a testing framework that looks nothing like the rest of the repository.

An eval for a Claude app requires no such framework. The runner, which is the part that sends each example input through the app, is usually a plain Python script. It can equally be a CLI, a pytest suite or whatever fits the stack.

The `/claude-api build-eval` command of the claude-api skill follows that rule: it reads how the codebase is already structured and fits the eval into it instead of imposing a framework. For this project, one more subcommand that runs the sample captions through the translation step is a valid runner, alongside the inputs and a grader.